**"Status check before trigger" in the tres-cost-basis skill**

"Status check before trigger" is a guardrail of the tres-cost-basis skill, which belongs to the TRES Finance plugin for Claude Code and manages cost basis calculation. Under it, Claude is told to look up the current calculation status before triggering a recalculation in TRES Finance. Should that status already be `IN_PROGRESS`, Claude is to let the user know that the calculation is still running.